**Structured outputs**

Structured outputs is the Claude Platform feature that provides guaranteed, schema-validated JSON output from Claude. The developer supplies a schema, which is a definition of the JSON's shape, and the response follows it. In the Messages API, structured outputs is also the recommended alternative to a prefill (starter text in a final `assistant` message) when the goal is JSON that follows a schema.